A **Safety Case and Transcript storage** refusal of an Amazon S3 bucket whose roles don't have fixed names (fixed names look like `anthropic-efs-ingest`) is usually handled from the list of failed checks: fix what it shows, then save the workspace again. Enterprise Frontier Safeguards (beta) has three cases for your Anthropic account team instead: the only failed check starts with "Another organization's External Storage", the message says the bucket can't store Cases and transcripts, or it says storage can't be attached for transcripts yet.